A consumer protection clinic in San Diego takes on a home health aide who has been sued over a debt in state court. The student team has not decided whether to respond to the allegations or attack the complaint itself, and wonders whether the choice changes the rough timing.

According to the California plausibility bands, the rough date windows in Anthropic's legal-clinic plugin (Claude for Law School Clinics), it does not. An answer to a non-UD complaint, meaning one that is not an unlawful detainer, sits at about 30 days after service, citing CCP § 412.20 / § 430.40 with an instruction to confirm. A demurrer or motion to dismiss, filed in lieu of an answer, also sits at about 30 days after service, citing CCP § 430.40.

These windows only catch gross arithmetic errors. The students compute the date themselves and verify the citations.